Tradeoffs, in Claude API cost optimization, are the levers that exchange cost for intelligence. There are four: budgets, effort, model choice and multi-model architectures. Each of them changes what the model can do, which is why they are saved for last. Pushing one too far costs output quality, a loss that the free wins (levers such as prompt caching that cut spend at unchanged quality) never cause.